A developer building a travel-booking assistant has written a `while` loop around the Claude Messages API. It checks each response for tool requests, calls the flight-search function, packages the output, sends it back, and tries to work out when to stop. Each new tool adds more plumbing to maintain.

The tool runner, a beta helper in the Claude SDKs, performs this agentic loop automatically. It calls the API, detects tool use requests, executes the developer's tool functions, feeds the results back to Claude, and repeats until Claude stops calling tools. The developer supplies the functions, such as flight search and hotel lookup, and the runner handles the back-and-forth. Iteration ends when Claude makes no further tool calls, and the last yielded message is the final response. The runner ships in the Python, TypeScript, Java, Go, Ruby, PHP and C# SDKs.